An online stationery store has run Google ads for years, and its e-commerce coordinator, Priya, has been told to copy those campaigns over to Bing. Her worry is that she can't tell what will carry across and what she should look at once the copy is done.

Both questions are handled by `microsoft-google-import-check`, a skill in the Claude marketplace plugin Microsoft Ads Skills by PaidSync.ai. It plans and checks a Google Ads import into Microsoft Advertising. First, it covers what comes over under the options chosen, including goals, audiences, account negatives and URL settings. What transfers is therefore described in terms of the import options Priya picks. Second, it covers the settings to recheck afterwards. Since the skill both plans and checks, she can use it while preparing the import and again when reviewing the result.